**Annotated listing: approving tool calls in a Claude Managed Agents session with Java**

A Managed Agents tool call can pause until the client allows or denies it. This listing, for the Anthropic Java SDK's `client.beta()` API, finds such calls and answers them. `stream` is the open event stream for `session`.

```java
import com.anthropic.models.beta.sessions.events.BetaManagedAgentsAgentEvaluatedPermission;       // (1)
import com.anthropic.models.beta.sessions.events.BetaManagedAgentsUserToolConfirmationEventParams; // (1)
import com.anthropic.models.beta.sessions.events.EventSendParams;

BiConsumer<String, Boolean> confirm = (toolUseId, allow) ->
    client.beta().sessions().events().send(session.id(), EventSendParams.builder()
        .addEvent(BetaManagedAgentsUserToolConfirmationEventParams.builder()
            .toolUseId(toolUseId)                                                  // (2)
            .result(allow
                ? BetaManagedAgentsUserToolConfirmationEventParams.Result.ALLOW
                : BetaManagedAgentsUserToolConfirmationEventParams.Result.DENY)
            .build())
        .build());
var ask = Optional.of(BetaManagedAgentsAgentEvaluatedPermission.ASK);              // (3)

for (var event : stream) {
    if (event.isAgentToolUse()) {                                                  // (4)
        var call = event.asAgentToolUse();
        if (call.evaluatedPermission().equals(ask)) confirm.accept(call.id(), approve(event));
    } else if (event.isAgentMcpToolUse()) {                                        // (4)
        var call = event.asAgentMcpToolUse();
        if (call.evaluatedPermission().equals(ask)) confirm.accept(call.id(), approve(event));
    }
    // idle, error and terminated branches omitted
}
```

1. The first class serves to spot a paused call, and the second to reply to it. Both come from the `sessions.events` package.

2. A confirmation holds two things: the ID of the call being answered and a verdict of `ALLOW` or `DENY`. It goes into `EventSendParams` through `addEvent` and is sent to the session.

3. The comparison value is `ASK` wrapped in an `Optional`. Calls whose evaluated permission differs from it receive no confirmation. The `approve` function is not part of the SDK: the developer writes it, and it should return a denial when the run is unattended.

4. Agent tool calls and MCP tool calls arrive as separate event variants, so each needs a branch. The bodies match because both variants offer `id()` and `evaluatedPermission()`, and one confirmation event type answers either. The `for` form needs SDK 3.3.0 or newer.